Meetings, Team Chat and Whiteboard are examples of the product-scoped MCP servers that Zoom's documentation points toward, although Zoom-hosted MCP access is still evolving. That is how the `zoom-general` skill in the partner-built Zoom plugin (`anthropics/knowledge-work-plugins`) describes MCP availability. To handle this layout, it treats one skill, `zoom-mcp`, as the parent entry point for MCP work and directs MCP requests that are specific to Whiteboard to `zoom-mcp/whiteboard`.